Mei keeps a table of background jobs in her internal data-cleaning app. Each time an update about a job comes in, she overwrites the whole row with it, and the job's description vanishes the moment the job finishes.

The message she is handling in the TypeScript Agent SDK is `SDKTaskUpdatedMessage` (`type: "system"`, `subtype: "task_updated"`). It is emitted when a background task's state changes, for example when it goes from `running` to `completed`. Its `patch` object is meant to be merged into the host application's local task map, keyed by `task_id`. Every field in `patch` is optional, so overwriting the row loses whatever the patch left out.

```typescript
import { query } from "@anthropic-ai/claude-agent-sdk";

const tasks = new Map<string, object>();

for await (const message of query({ prompt: "Clean the sales exports" })) {
  if (message.type === "system" && message.subtype === "task_updated") {
    tasks.set(message.task_id, { ...tasks.get(message.task_id), ...message.patch });
  }
}
```